After lining up her project against two others, a structural biologist notices that one of the rivals looks stronger on paper. It needs an instrument her department lacks, and she wonders if she is wasting her time.

The comparative questions in Phase 5 of the Optimization Function Selection reference, from the scientific-problem-selection skill in Anthropic's bio-research plugin, walk through this moment. They ask which project would be most impactful if they all worked, which has the best risk-adjusted impact, and whether the scientist is pursuing the best option. If she is not, the last question asks why. The reference notes that there are sometimes good reasons, naming resources, expertise and timing. Her missing instrument is a resource constraint of exactly that kind, so she can record it as her answer to "why" and then check how the projects rank once risk is taken into account.